# Briefing for drug protocol writers: what initialization asks for

**Subject.** The Clinical Trial Initialization Skill opens the clinical-trial-protocol skill in Anthropic's `anthropics/healthcare` GitHub repository. This briefing covers its handling of drug interventions.

**Core items.** Five pieces of information are requested in Step 2. They are the official or working name of the pharmaceutical or biologic; a description of 2-3 sentences giving mechanism of action, formulation and route of administration; the indication, which is the condition or disease to be treated; the target population by age, disease stage and prior treatments; and special considerations such as known safety concerns, prior clinical data and mechanism insights.

**Existing documents.** Substantial documentation placed in the first prompt is kept. Claude is told to record it as "initial_context" in the waypoint file, the saved JSON metadata used by later steps. An investigator's brochure, preclinical or Phase 1/2 results, chemistry data, a manufacturing process, market research and preliminary efficacy/safety evidence all count, as do technical specifications, engineering design documents and clinical rationale.

**Follow-up questions.** A writer who gives clear, complete information should not be asked the optional discovery questions of Step 2.6, which are reserved for input that is unclear, ambiguous or missing critical details.

**Examples of follow-up.** For a drug with an unclear phase, such as a "cancer immunotherapy", the sample questions are:
1. "What phase trial are you planning? (Phase 1/2/3)"
2. "Is this first-in-human, or do you have prior safety data?"
3. "What is the target cancer type and line of therapy?"

Where the comparator is unclear, the samples ask what the intervention will be compared against (placebo, standard of care or active control) and whether existing treatments should be considered as comparators.